Working Group Leads in the Model Context Protocol (MCP) project carry SEP duties that go beyond those shared by all group leaders. A SEP is a Specification Enhancement Proposal. Under SEP-2149 (Final, created 2025-01-15), a Working Group Lead drives proposals through the SEP process to resolution and triages the SEPs that fall in the group's scope area. Triage includes closing a SEP that does not fit the roadmap, provided the rationale is documented. The SEP's authors may appeal a closure to Core Maintainers.